**Q: Can my Claude Code mod's slash command run while Claude is in the middle of working?**

It can if you opt in when you register it. Add `immediate: true` to the object you pass to `$.command.register`, the mods API method that adds a command, in your `session.start` hook:

```javascript
on('session.start', async ($, e, next) => {
  await $.command.register({
    name: 'standup',
    description: 'Summarize what changed today',
    argumentHint: '[days]',
    immediate: true,
  })
  return next(e)
})
```

One trade-off comes with it. Hiding a command's output from Claude with `isTextDisplayOnly: true` requires leaving `immediate` off the registration. If you set `immediate: true`, Claude can read the text the command returns.